To check a chat file downloaded from the Claude Compliance API against a hash, trust the one computed over the exact served bytes. That hash is the `Content-MD5` header (base64 per RFC 1864) set by GET `/v1/compliance/apps/chats/files/{claude_file_id}/content`, and it takes precedence in any disagreement. The other hash was recorded at upload time for the file's preferred downloadable variant and is written in lowercase hex. It appears in the metadata as `md5`, and it can be null when nothing was stored.